**Q: My Anthropic federation rule already points at our Okta issuer. Doesn't that limit it to my app, so I can skip `subject_prefix`?**

It doesn't. In Workload Identity Federation, a federation rule decides which identity tokens can be exchanged for a Claude API access token. Every Okta service app under one authorization server has the same issuer, so the issuer cannot tell your app from its neighbors. Leave `subject_prefix` out and the rule matches all service apps on that server. Any team that can register a service app there could then get a federated Anthropic token. Okta puts the app's Client ID in the `sub` claim for `client_credentials` tokens, so setting `subject_prefix` to your app's full Client ID restricts the rule to that app.